Requests made to Claude for a customer who is being offered zero data retention (ZDR) have to be attributed to that customer. The work runs in order: create profiles, attribute requests, then check the traffic, and on a cloud platform look up what needs linking first. Finishing it satisfies one prerequisite without qualifying anybody, since only eligible business customers can be offered ZDR on the models the terms cover, and not all customers are eligible. The value sent on those requests is the user profile ID.